Matter history in the litigation-legal plugin, part of Anthropic's claude-for-legal repository, is append-only. Each matter has an event log named `history.md` in its folder under `matters/`, and entries are added to it without past ones being rewritten. If something recorded earlier was wrong, the plugin's README says to note the correction as a new entry. Its wording is "don't edit the past."